**Q: Our script looks up a role by matching the name "Project Editor". Built-in names are fixed, so that's safe, isn't it?**

It isn't safe. In the Claude API's RBAC Roles API, which is available to Claude Enterprise organizations only, `display_name` is the name of the role. For a built-in role, it is Anthropic's name for the access that the role grants, and Anthropic may change it. A script that matches on the text "Project Editor" would stop finding the role after a rename.

For a lasting reference, store the role's `id`. Call `GET /v1/organizations/rbac_roles`, find the role once, and save its ID, which looks like `rbac_role_016J8xVtKpDq3Wy9ZmN2hR4s`. Use `display_name` for showing the role to people.